**Q: Does the Autodesk Product Help plugin only cover a handful of Autodesk's products? I assumed it was limited to a few big ones.**

No, the claimed coverage is much wider than a handful. According to its listing on the Claude marketplace, the Autodesk Product Help MCP Server, which the plugin is built on, enables accurate, real-time answers across 110+ products. The listing says the server does this by connecting AI agents directly to Autodesk's official product documentation. Both the 110+ figure and the description of the answers as accurate and real-time are claims made in the listing itself.